**Q: I've been doing CAD automation for years, and my sense is that a variant that quietly rebuilds into the wrong shape is more dangerous than one that throws an error. Does Claude for Manufacturing see it that way?**

Yes. The plugin's design-space-explore skill tells Claude to verify, after each variant, that the CAD model actually regenerated without error before recording that variant as successful. Its reasoning matches yours. A silent failure can still leave behind a geometry, just not the one the parameters describe. The skill ranks that outcome as worse than an explicit failure, "because nothing downstream will know to distrust it." Getting some shape back from the CAD tool is therefore not treated as evidence of success; a clean, verified regeneration is what counts.